**Honestly, doing my taxes scares me. Did anyone at Intuit talk about that when explaining why they added Claude to TurboTax?**

Nhung Ho, Vice President of AI at Intuit, addressed exactly that in Anthropic's case study on the company. "There is a lot of fear associated with doing your taxes because you're worried about unintentionally making a mistake," Ho said, adding, "We want to build experiences that help our customers feel much more confident at every step." Filer confidence was the stated reason Intuit worked with Anthropic and Amazon Web Services to bring Claude into Intuit Assist for TurboTax, which explains tax calculations during federal reviews.